**Q: I told Claude Code to upload my project's `.env` file to a connected app and it refused. I thought it would send any file I named.**

Naming a file isn't always enough. Claude Code checks files before sending them through file transfers with connectors, the beta feature for sending files to connected apps. It refuses most files that are named like credentials, such as `.env` or `.pem` files.

The exception is a file you attached yourself. If you really intend for that file to go to the app, attach it instead of pointing Claude Code at it. The connected app then handles the file under its own terms and privacy policy, or under your organization's agreement with the app.